At a game studio, Keiko runs the build infrastructure. She wants an agent's working environment to run on the studio's own machines, and she wants to roll the agent out with secrets supplied as environment variables. Her C# tooling is on a version of the Anthropic library from early May 2026 and has neither capability.

Both belong to Claude Managed Agents, and the Anthropic C# SDK added them in two releases. Self-hosted sandboxes, meaning sandboxes that you host yourself, arrived in version 12.22.0 (2026-05-19), along with sandbox helpers in the client. Managed Agents deployments and environment variable credentials followed in version 12.29.0 (2026-06-09). If Keiko needed only the sandbox on her own machines, 12.22.0 would be enough. Because she also needs deployments and environment variable credentials, she upgrades to 12.29.0 or later.